**How Claude Code handles a 400 or 422 from a gateway with tool search on**

Status codes 400 and 422 from a gateway trigger a particular retry in Claude Code 2.1.304: the request is sent again with tool search left out. This matters for setups that reach a gateway through a custom `ANTHROPIC_BASE_URL`, because the same release made one feature the default there. That feature, now enabled unless the retry drops it, is tool search.